A help desk technician gets a ticket from a data engineer: a command that a friend at another company recommended, `claude import`, doesn't work on her work laptop. The technician suspects a bad install.

The cause is the way the company connects. Developers there sign in through the Claude apps gateway, a self-hosted service between Claude Code and the model provider. On gateway sessions, the Claude Code CLI skips the feature-flag fetch, so features that need feature-flag fetching are not available.

`/import` and `claude import` are two examples of what that turns off, and they are not the complete list. When a Claude Code feature is missing only for people signed in through the Claude apps gateway, the technician should check whether it is one that needs feature-flag fetching before troubleshooting the laptop.